**`aws:SourceAccount` in both service principal statements**

`aws:SourceAccount` is a key policy condition that causes attaching a customer-managed encryption key (CMEK) to fail on Claude Platform on AWS. The reason is that Anthropic's calls to your key send only the source ARN. Take the condition out of both service principal statements, not just one of them, and leave the `aws:SourceArn` condition in the policy.